Advertisers who want to report on and manage Google Ads, Microsoft Ads (Bing Ads) or Yahoo! JAPAN Ads search campaigns from inside Claude can use a marketplace plugin built by Windsor.ai. It appears in two categories, Marketing and APIs. Anthropic has verified the identity of its developer, which is what the listing's "Verified" tier means. The plugin's name is Windsor.ai for Search Ads.